**Field reference: how the ncr-writeup skill marks uncertainty**

The ncr-writeup skill in Anthropic's Claude for Manufacturing plugin uses specific fields and flags to keep unknowns visible in a nonconformance report (NCR). Some fields may be null and some may not.

**`qty`, `uom`, `checked`.** These describe a containment location in the structured record. The `shared/contracts/ncr.md` contract requires `qty` and `uom`, so null is not permitted for an unchecked location. Claude is to write `qty: 0`, `uom: <the part's unit>`, `checked: false`. Making "unknown" expressible in the payload would require a contract change, raised with the contract's owner.

**`qty_found` and `qty_found_reason`.** Null is the required value when no count of found parts was recorded. The reason field accompanies it, and Claude never supplies a number of its own.

**`qty_suspect_is_minimum`.** Claude sets this when a widened suspect quantity is still only what can be counted. The figure is then printed as a floor everywhere, as in "at least 660".

**`escape_possible` and `escape_detected_at`.** An escape is suspect parts reaching a customer. If customer locations are unchecked while shipment is plausible, the first field is set and the second stays null. The customer notification is drafted as conditional on the shipment check, which is named as an action with an owner to fill.

**`ncr_part_differs` and `ncr_dated_before_wo`.** These flags appear on the `ncrs` tab of the plugin's consolidated dataset, and Claude consults them when checking a prior NCR's part label. Either flag stops that NCR from counting as same-part history. So does finding that the ERP holds a different part for the cited work order. The prior NCR is then listed as unreliable, with both parts shown and a statement of what would settle the matter.